`subject_prefix` in an Anthropic federation rule determines which SPIFFE IDs match the rule, and it should be as specific as the workload allows. A value such as `spiffe://prod.example.com/ns/inference/sa/worker` matches one exact identity. The wildcard form `spiffe://prod.example.com/ns/inference/*` is looser and is appropriate under a single condition: every workload registered under that path ought to map to the same Anthropic service account for its Claude API calls.